**Anthropic managed Claude on Google Cloud: account, then request**

For Claude Models on Google Cloud (Anthropic managed), the route to a first request has a fixed order: set up the account, then send the request. In this offering Anthropic operates the Claude API, the Google Cloud project gets a new Anthropic organization, and the request format matches the Claude API, with `model` in the request body and an `anthropic-version` header. The instructions for setup and for the first call are at https://platform.claude.com/docs/en/build-with-claude/claude-models-on-google-cloud/anthropic-managed.